PHP cannot find a class in a sprint-reporting tool's session code. The developer was adding stored GitHub credentials to a conversation, copied a `use Anthropic\Beta\Agents\...` line from the agent setup, and changed only the class name.

The namespace is the cause. In the Claude PHP SDK, `BetaManagedAgentsAgentParams` lives in `Anthropic\Beta\Sessions`, not `Anthropic\Beta\Agents`. With the import corrected, a Claude Managed Agents (beta) session receives its MCP credentials through `vaultIDs`, an array of IDs of vaults, which hold credentials for the MCP server URLs that the agent declares:

```php
use Anthropic\Beta\Sessions\BetaManagedAgentsAgentParams;

$session = $client->beta->sessions->create(
    agent: BetaManagedAgentsAgentParams::with(
        id: $agent->id,
        version: $agent->version,
    ),
    environmentID: $environment->id,
    asyncTools: ['type' => 'enabled'],
    vaultIDs: [$vault->id],
);
```

The agent must already exist, and is identified here by `id` and `version`. The snippet needs PHP SDK 1.0.0 or later.